Hikers using a trail-advice app lose signal on a ridge and send their next question whenever coverage returns. The developer lets the server hold the chat between turns and is tempted to guess from the clock whether it is still there.

Message threads (Messages API beta, header `message-threads-2026-08-12`) need no such timer. The app simply tries and reacts:

1. Send the continue request: the new messages and `"thread": {"type": "continue", "previous_message_id": "<previous id>"}`.
2. If it fails with HTTP 404 and the code `thread_not_found`, replay. Send a new request with `"thread": {"type": "create"}`, the full conversation including the hiker's new question, `system` and `tools`.
3. Use the `id` of that new response as `previous_message_id` on the following turn.

Step 2 draws on the app's own saved messages, so it has to keep them for the whole hike.